Comparing Claude models on accuracy, response quality, and edge-case handling requires something to compare them on. The prompts and data should be the ones the application really uses, and the results are then weighed as performance against cost. All of this follows the first step, which is creating benchmark tests for the particular use case. Having that good evaluation set matters more than any other step when deciding on an upgrade or a change of model.